**My Python loop prints "None" for some Claude Enterprise members' limits. Is data missing?**

Nothing is missing. On an effective spend limit row (the limit that actually applies to a member), a null `amount` means unlimited, so substitute a label. This Python SDK loop over the Spend Limits API, under the `client.beta` namespace, does that:

```python
import anthropic

client = anthropic.Anthropic()

effective_limits = client.beta.organization.spend_limits.effective.list(limit=20)

for effective_limit in effective_limits:
    scope = effective_limit.scope
    if scope.type == "user":
        amount = effective_limit.amount or "unlimited"
        print(f"{scope.user_id}: {effective_limit.period_to_date_spend} of {amount}")
```

Confirm that `scope.type == "user"` before reading `scope.user_id`. Put an Enterprise Admin API key with the `read:spend_limits` scope in `ANTHROPIC_API_KEY`. The SDK fetches further pages as you iterate, so `limit=20` is the page size, not the total.